A product manager at a marketing software startup is comparing AI model vendors and wonders why an established company in her field picked the one it did. She is looking for the reasoning, not only the name. Copy.ai, a go-to-market AI platform, offers one published answer. According to Anthropic's case study, Copy.ai chose Anthropic because Claude could go beyond simple text generation and deliver complex cognitive tasks. The case study describes those tasks as well-suited for marketing and content creation, fields where creativity and brand consistency matter. Producing words alone, then, was not the deciding test for Copy.ai. The choice rested on Claude handling the more demanding work that marketing content involves, and many of Copy.ai's capabilities are powered by Claude.